**The timeout under `CLAUDE_HELPER_CONTEXT=mid-session-refresh`**

`CLAUDE_HELPER_CONTEXT=mid-session-refresh` is the environment value that Claude Desktop on 3P sets when it re-runs the credential helper, the executable that prints its inference token, to recover a session mid-turn. In this context the run's timeout is also capped at 20 seconds, on top of the general bound in `inferenceCredentialHelperTimeoutSec` (default 60, maximum 600). The cap keeps a slow helper from stalling the turn. A helper's silent path, such as returning a cached token or using a refresh-token grant, should comfortably finish within those 20 seconds.